# Architecture decision record: routing one conversation across Claude models and clouds

**Context.** Our router picks a Claude model per turn and can send requests through the Claude API or Amazon Bedrock. Histories contain thinking blocks, each with a `signature` that holds Claude's full reasoning in encrypted form.

**Decision.** The router forwards thinking blocks untouched, whichever model wrote them.

**Reasons**

- The API discards blocks that the current model can't read and charges nothing for them. Removing them ourselves would additionally forfeit a fallback credit.
- Turns from a model or setting that didn't think need no repair. With adaptive thinking, an assistant message lacking a thinking block is valid.
- The router can't inspect a signature to decide for itself. The value is opaque, not to be parsed or measured. It exists so that the API can verify Claude wrote the block and restore the reasoning later.
- Clients may use different thinking `display` values, because the signature doesn't vary with `display`.

**Constraints.** Signatures work across platforms, with two limits. For some models, a block works only in the account that produced it or in a linked account. For models with preserved thinking, a block is bound to the system prompt, tools and messages that came before it, so the router must not assume it can swap those freely.

**Platform coverage.** Thinking blocks are stable on both current targets. They are also stable on Amazon Bedrock (bedrock-runtime), Claude Platform on AWS, Microsoft Foundry, and Claude Models on Google Cloud in its Anthropic managed and Google managed forms. The feature is eligible for zero data retention (ZDR), with restrictions for Covered Models.